**I fixed the reported cache miss and now I get a different reason. Why wasn't it listed the first time?**

*Cache diagnostics said `system_changed`, so I cleaned up my system prompt. Now it says `messages_changed`. I assumed the response listed everything wrong.*

It doesn't. Cache diagnostics on the Claude API compares two requests and reports only the earliest place where they diverge. Any later difference can stay hidden behind that first one, so your message history problem may have existed all along.

Work through the reasons in the order they appear. Fix the one in `cache_miss_reason.type`, send new requests with `diagnostics.previous_message_id` set to the preceding response `id`, and see whether another divergence shows up.